# Recipe: Check Both Type and Code on a Claude API Stream Error (Python)

**Goal.** Stream meeting notes from `claude-opus-5-6` and print a distinct message for overload and for the monthly spend cap.

**You need.** The latest version of the Anthropic Python SDK.

```python
import anthropic

client = anthropic.Anthropic()

try:
    with client.messages.stream(
        model="claude-opus-5-6",
        max_tokens=1024,
        messages=[{"role": "user", "content": "Draft a meeting notes template."}],
    ) as stream:
        for text in stream.text_stream:
            print(text, end="", flush=True)
except anthropic.APIStatusError as e:
    if e.error_code == "enforced_spend_limit_reached":
        print("\nMonthly spend cap reached:", e.api_message)
    elif e.type == "overloaded_error":
        print("\nOverloaded:", e.api_message)
    else:
        raise
```

**Method.**

1. Place the `with` block and the loop over `stream.text_stream` inside `try`, because an error event (an error that the API sends after the stream has started) can arrive while text is printing.
2. Catch `anthropic.APIStatusError`, the one type under which Python delivers all error events.
3. Compare `e.error_code` with the code of interest. An event can carry a code in addition to its `error.type`, though not every event does.
4. Compare `e.type` with `"overloaded_error"`.
5. Finish with a bare `raise` so that unhandled errors keep propagating.

**Substitutions for other SDKs.**

| SDK | Catch | Read the code with |
|---|---|---|
| TypeScript | `APIError` | `errorCode` |
| C# | `AnthropicSseException` | `ErrorCode` |
| Java | `SseException` | `errorCode().orElse(null)` |
| PHP | `APIStatusException` | `getErrorCode()` |

Go surfaces error events as `*anthropic.Error` and Rust as `StreamError::Event`. In Ruby, replace the string in the comparison with the symbol `:enforced_spend_limit_reached`.